# How to assemble, build and register a Go MCP server

These steps take a Model Context Protocol (MCP) weather server written with the MCP Go SDK from `main` to an entry in Claude for Desktop. You need Go 1.25 or higher and the `github.com/modelcontextprotocol/go-sdk/mcp` package. `getForecast` and `getAlerts` stand for your handlers, the functions that carry out each tool's logic.

**1. Write `main`.**

```go
func main() {
	server := mcp.NewServer(&mcp.Implementation{
		Name:    "weather",
		Version: "1.0.0",
	}, nil)

	mcp.AddTool(server, &mcp.Tool{
		Name:        "get_forecast",
		Description: "Get weather forecast for a location",
	}, getForecast)

	mcp.AddTool(server, &mcp.Tool{
		Name:        "get_alerts",
		Description: "Get weather alerts for a US state",
	}, getAlerts)

	if err := server.Run(context.Background(), &mcp.StdioTransport{}); err != nil {
		log.Fatal(err)
	}
}
```

`mcp.NewServer` creates the server with the name and version given in `mcp.Implementation`. Each `mcp.AddTool` call pairs a tool's name and description with its handler. `server.Run` with `&mcp.StdioTransport{}` starts serving over stdio, and any returned error goes to `log.Fatal`.

**2. Compile.** Run `go build -o weather .` and the binary appears at `./weather`.

**3. Find the absolute path.** From the project directory, run `pwd` on macOS or Linux, or `cd` in Windows Command Prompt.

**4. Register the binary.** In `claude_desktop_config.json`, a compiled Go server needs only a `command`. The macOS and Linux form is:

```json
{
  "mcpServers": {
    "weather": {
      "command": "/ABSOLUTE/PATH/TO/PARENT/FOLDER/weather/weather"
    }
  }
}
```

Claude for Desktop reads this as two instructions: a server called "weather" exists, and it is launched by running the binary at that path. On Windows, add `.exe` and write the path with `\\` or `/`. Save the file and restart the app.